Mei supports an internal booking tool, and a colleague reports that the save button sometimes does nothing. She needs to find out whether a request left the browser, whether an error appeared, and what the page looked like at that moment.

The Chrome DevTools plugin in the Claude marketplace has tools for each question. It inspects network requests, which shows what the page sent. It reads console messages with source-mapped stack traces, meaning that errors are traced back to the original source code. It captures screenshots and takes DOM snapshots, which record the page's element structure. It also executes JavaScript in the page context. Mei can ask Claude to click save in her running application in Chrome and then check the requests and console messages.